**claude.ai plugins absent after upgrading Claude Code**

If your claude.ai sign-in dates from an earlier Claude Code version, your account's plugins may not appear in terminal sessions yet. That older sign-in gains plugin coverage only when Claude Code renews it, which happens in the background. You can wait for the renewal or speed things up by running `/login` once more. After the fresh sign-in, syncing starts at your next launch of Claude Code.